**Round-0 diagnostic: the two workload profiles side by side**

The round-0 diagnostic sorts a Claude workload into one of two profiles ahead of a model × effort cost search.

- Output-heavy, multi-turn and effort-sensitive: the winner is expected near the low-effort cells of the top (most capable) rows.
- Input-heavy, single-shot and effort-flat: the exception class, where per-token price dominates and the walk is expected to step down quickly toward the bottom rows.

These are expectations that guide where repeat runs are budgeted; the walk still verifies the result on the user's own eval.